Restoring a Claude Compliance API Activity Feed reader that receives 403 requires a different key rather than a retry. A Claude Console Admin API key will work, as long as the Compliance API was enabled for the organization when that key was made; one created without it enabled misses the needed scope and is refused too. A freshly created Compliance Access Key will also work if the scope is included at creation. In both cases the goal is a key carrying `read:compliance_activities` for `GET /v1/compliance/activities`.